The install date of Claude's Microsoft 365 connector determines whether a Team or Enterprise organization has the limit that keeps users from choosing Always allow for 11 Outlook, Calendar, and Teams write tools. An organization that adds the connector for the first time after November 9, 2026 doesn't have the limit, unless it has enabled HIPAA. Removing the connector and adding it again doesn't lift the limit, and doing so usually keeps the organization's original install date.